**How the Outcomes grader is provisioned**

The Outcomes grader in Claude Managed Agents (beta) is created fresh after every writer turn and is stateless. The platform gives it the same model and the same tools as the writer agent, hands it the rubric and lets it inspect the artifact. It returns a verdict for each criterion. Should any criterion fail, the grader's explanation is sent directly to the writer, which uses it for the next revision.